Tomasz facilitates design workshops, and his small groups keep talking past their slot. He asks the engineer who maintains his Windows meeting app whether the groups can end on their own after a quarter of an hour, with a minute's notice.

The Zoom Windows Meeting SDK handles this through fields of `BOOption`, the struct that holds breakout room settings. `IsBOTimerEnabled` turns the timer on, and `timerDuration` gives its length in minutes; the Zoom plugin's example uses 15. `IsTimerAutoStopBOEnabled` closes the rooms automatically once the timer ends. A separate field, `countdown`, sets the warning before closing, and `BOStopCountdown_Seconds_60` gives 60 seconds.

```cpp
BOOption option;
option.IsBOTimerEnabled = true;
option.timerDuration = 15;  // 15 minutes
option.IsTimerAutoStopBOEnabled = true;
option.countdown = BOStopCountdown_Seconds_60;
bool success = creator->SetBOOption(option);
```

Here `creator` is the `IBOCreator` pointer that the host receives.